Nadia runs weekly trivia nights through a custom Windows app. She needs to eject a heckler, fix a contestant's misspelled name, appoint co-moderators for a round, and hand the event to a colleague when she leaves early.

All of these admin actions live on `IZoomVideoSDKUserHelper` in the Zoom Video SDK for Windows, which the app gets from `getUserHelper()`. The Zoom plugin's Windows API reference (a partner-built plugin in anthropics/knowledge-work-plugins) lists five methods. `removeUser(user)` kicks someone from the session, and `changeName(user, name)` renames a participant. `makeManager(user)` promotes a user to manager, and `revokeManager(user)` demotes a manager. `makeHost(user)` transfers the host role, which is what Nadia needs before leaving.

Her developer should note the return type. Each of these five methods returns `bool`, whereas many other SDK calls return `ZoomVideoSDKErrors`.